**Q: I'm about to open a pull request with the eval that `/claude-api build-eval` made for our Claude app. Is the Python runner script all that needs to go in?**

The runner alone is not enough. The recommended commit has four parts: the runner, which sends each case through your app; the input examples; the grader, which scores each output; and the `.claude/hillclimb/<flow>/` directory, leaving out its `traces/` transcripts. The runner and inputs may live outside that directory, so collect them from wherever they are.

Write a commit message that names the flow and the baseline score. For a flow called `support-triage` that scored 0.82, something like "Add support-triage eval, baseline 0.82" covers both.